**Change workspace: moving a Linked billing app's default workspace**

The default workspace is where requests with customers' own access tokens run for a Linked billing app (Claude Platform OAuth, beta). To move it, in order:

1. Make sure that the operator service account is a member of the new workspace.
2. On the **Client authentication** tab in the Claude Console, click **Change workspace**, select the workspace, and click **Save**.
3. Wait a few minutes for the change to reach `auth.claude.com`.
4. Refresh the OAuth tokens of every customer who has a refresh token.
5. Have each customer without one approve again with the same scope.